# Decision guide: output style or another Claude Code feature?

Claude Code offers several ways to shape what Claude does. An output style sets Claude's role, tone, and response format for a session, and it is often confused with its neighbors. Work through these questions in order.

1. **Must it happen without exception?** Use a hook. Formatting after each edit and blocking a command are typical cases. Claude Code itself runs a hook at a lifecycle event, so the result does not hinge on Claude obeying an instruction. An output style is only an instruction, and nothing enforces it.

2. **Is it knowledge about the project?** Put conventions, commands, and structure in CLAUDE.md. That file holds what Claude should know about the codebase, and it remains loaded regardless of the style you choose.

3. **Does it cover one kind of task?** A release checklist or a review procedure belongs in a skill. Claude loads a skill only when you invoke it or the task matches, which keeps it out of unrelated responses.

4. **Does the work need its own instructions, model, and tools?** Define a subagent. It handles a focused task in a separate context, under its own system prompt, and sends a summary back to your conversation.

5. **Do you want to add instructions at launch?** Pass `--append-system-prompt` when you start Claude Code. The flag adds to the system prompt and takes nothing out.

6. **Should every response have a particular voice, length, or format, or should Claude play a different role?** Choose an output style. It covers the whole session, and one command switches it. If the need is narrower than every response, return to the earlier questions.